To publish a Claude plugin of their own, a developer submits it at claude.ai/directory/manage, and to find plugins a user goes to claude.ai/plugins. Opening a pull request against anthropics/knowledge-work-plugins is not the route, because pull requests there are not actively maintained and that GitHub repository carries Anthropic's plugins only. For the same reason, its `.claude-plugin/marketplace.json` should not be read as a full catalog of Claude plugins.